**Q: We use citations over long documents on the Claude API. Where does the cache marker go, on the citations themselves?**

Put it on the documents. Claude prompt caching can't directly cache sub-content blocks, and citations are that kind of block. The rule is to cache the top-level block.

For citations, this means the top-level document content blocks that supply the material being cited. Those are cacheable, so marking them with `cache_control` is how the two features work together: you cache the documents that the citations point back to.

One more exclusion to keep in mind while placing markers is that empty text blocks can't be cached, so an empty block is no use as a breakpoint location.